An attacker who takes over the agentpolicy account in the claude-quickstarts openshell-policy design gains a great deal: write access to `policy.yaml`, the environment map and the ledger, plus the OpenShell gateway certificate, which lets it approve any rule on any Claude Managed Agents sandbox until `verify-sandbox` next checks that sandbox. The one thing out of reach is a wider ceiling, the signed limit on an agent kind's access. The account can neither sign nor swap out the signers file, provided `protect_signers` is in place.